# Review notes on a Kubernetes post-rollback change ticket

The ticket below was drafted for a Kubernetes deployment of self-hosted Claude Managed Agents that had just returned to its previous release by restoring a database backup.

> 1. Start the clients.
> 2. Set `dispatcher.retentionDays` back to its recorded value today.
> 3. Run `helm upgrade` for the production environment.

**Step 1 skips verification.** Clients come last. First restart the port-forward, if one was stopped, along with any workers that were stopped. Then start a session and ask the agent to run a command. A command that runs is the signal to start the clients. A failure here, or in an earlier rollback step, means troubleshooting the deployment instead.

**Step 2 is too early.** `dispatcher.retentionDays` controls idle cleanup, which deletes the `/workspace` files of idle sessions and was set to `0` for the rollback. After a restore, it stays off until the usual idle limit, such as 7 days, has passed since the restore. The ticket should also state the running release. If that release is 0.17.x or earlier, waiting a week isn't sufficient, and cleanup stays off until the next upgrade.

**A step is missing before the limit returns.** Copy the session files that the team wants to keep, because sessions past the limit can lose them within minutes.

**Step 3 covers too little.** Edit the value in the sandbox values files of the running release. Then run the sandbox chart's upgrade from that release's archive once per environment, each with its own Helm release name, namespace, and values file:

```bash
helm upgrade cma kubernetes/chart --namespace cma -f cma-values.yaml --wait
```